An organization admin traveling on an unlisted network might expect elevated rights to get them through, yet they are shut out like any other person. The same happens to a Claude Enterprise owner. The screen they meet is titled **Your current network can't access this organization** (shown, for Claude Enterprise, on the web and in the desktop apps). If the optional way back in was enabled, they can reach only the settings for the list of allowed IP ranges. This is how IP allowlisting, a beta feature of Claude organizations, treats administrators.